# Reading a spawn error in a Claude Code self-hosted environment

Self-hosted environments, in public beta on Team and Enterprise plans, can boot one Claude Code runner per session. The orchestrator runs a `spawn-runner` hook for each spawn request, and the environment's **Activity** tab reports the result: **Queued** while a session backs off after a failure, **Failed** once it is blocked. Expanding the session in either state reveals the spawn error, drawn from the final 512 characters of the hook's stderr. Hook authors should put a message there that someone can act on, and leave secrets out.

The wording of the error and the speed of the change to **Failed** tell you how the hook behaved. Consider a re-opened session, meaning one whose user sent a message after its runner exited, where the hook finds that a workload with the same name already exists. Four behaviors are possible.

**It exits 0 and creates nothing.** After 10 such requests in a row, the session becomes **Failed** with `runner did not register within ETA after max attempts`.

**It exits 1.** The session also becomes **Failed** after 10 consecutive requests. The error is the hook's stderr tail, or `exit 1` when stderr was empty.

**It exits 2 or higher.** The change to **Failed** is immediate. The error is the stderr tail, or `exit` followed by the code, such as `exit 2`.

**It waits until `--hook-timeout` ends.** Ten requests in a row lead to **Failed**. The error is the stderr tail, or `spawn-runner hook timed out after 60000ms` if nothing was written, with `60000` being the `--hook-timeout` value in milliseconds. The orchestrator's log gains a `timed out after` line as well.